Tax season is over, and an accountant's side project, a knitting-pattern explainer, finally gets some attention. Each question resends the same stitch glossary, so he adds one request-level setting to reuse it. With Claude Fable 5.2 on Amazon Bedrock, the call comes back as a 400.

The setting is top-level `cache_control`, which is how automatic prompt caching is requested. Automatic prompt caching is GA on Bedrock overall, yet Bedrock's `bedrock-runtime` endpoint answers top-level `cache_control` with a 400. Claude Fable 5.2 and Claude Mythos 5.2 are served on Bedrock through that endpoint only, so neither model can avoid the error by switching Bedrock endpoints.

The fix is to remove `cache_control` from the top level of the request and use explicit cache breakpoints for the glossary instead. The same change applies if he moves the explainer to Claude Mythos 5.2 on Bedrock.